**Q: Surely tracing is all-or-nothing per process? My Go binary has a user-facing API and a load-test mode, both calling Claude, and I only want OpenTelemetry spans from the first.**

It isn't all-or-nothing. The Anthropic Go SDK accepts its OpenTelemetry options at client construction, so one program can hold a traced client and an untraced one side by side:

```go
client := anthropic.NewClient(option.WithTracerProvider(provider))
quietClient := anthropic.NewClient(option.WithoutOpenTelemetry())
```

Give `client` to the user-facing handlers. It uses `provider`, the OpenTelemetry tracer provider you built for your app. Give `quietClient` to the load-test code path; it was created with `option.WithoutOpenTelemetry()`, so it is the untraced one. Which client a piece of code calls decides whether the SDK traces that call.